`anthropic.ToolParam` describes a tool that the developer defines, with a `Name`, a `Description` and an `InputSchema`. The `Tools:` field of an Anthropic Go SDK request does not accept it directly, because that field holds `ToolUnionParam` values. A pointer to the tool goes in the union's `OfTool` field.

```go
t := anthropic.ToolParam{
    Name:        "get_weather",
    Description: anthropic.String("Get current weather for a city"),
    InputSchema: anthropic.ToolInputSchemaParam{
        Properties: map[string]any{"city": map[string]any{"type": "string"}},
    },
}
tools := []anthropic.ToolUnionParam{{OfTool: &t}}
```